The Binder Gauntlet sample, kept in `binder-gauntlet/sample` of Anthropic's life-sciences GitHub repository, is a practice target for a first run at designing de novo miniprotein binders. Its target is the IgV domain of human PD-L1. The repository does not redistribute any Protein Data Bank or UniProt data. Users download the files themselves under each database's own terms: PDB archive data carries a CC0 1.0 public-domain dedication, and UniProt uses Creative Commons Attribution 4.0. None of the sequences or structures comes from a customer, a sponsor or an unpublished source.